**Am I right that Anthropic's finance guide puts AI adoption down to cost pressure alone?**

No, that is too narrow. Anthropic's guide "Claude for the financial industry", published on claude.com, names three pressures that executives face: margins, talent and regulation. Margins are the financial pressure on the list, and the other two concern people and rules. The guide's position is that AI is rapidly transforming financial services, and that executives dealing with these three pressures are embracing AI technology "for faster, better answers." This is Anthropic's own characterization of the industry, and it is how the guide opens.